**Field guide: where an agent on Claude Managed Agents gets its context**

An agent on Claude Managed Agents, Anthropic's hosted runtime, can draw on several kinds of outside material. Notebooks in anthropics/claude-cookbooks demonstrate four.

**Memory stores.** `CMA_remember_user_preferences.ipynb` follows a shopping agent that learns what a customer prefers in one session and recalls it in the next. A store is made with `memory_stores.create` and attached through `resources`, where each attachment can carry its own `instructions`. Your application can inspect memories and seed them. The notebook pairs a read-write store for each customer with a read-only store for the whole brand.

**Resources added mid-session.** `sessions.resources.add` gives a running session more resources. It appears in the sidebar of `CMA_explore_unfamiliar_codebase.ipynb`, whose main lesson is grounding in an unfamiliar codebase that holds a planted stale-doc trap.

**Repository skills.** With no `skills` field set on the agent, skills can still be discovered at session start from `.claude/skills/` at the root of a mounted repository. `CMA_use_skills_from_a_repo.ipynb` describes the layout the scanner expects and the read-then-follow protocol, along with lifecycle rules on the skill cap, single scan and lazy nested discovery.

**A database.** `CMA_with_mongodb_atlas.ipynb` connects MongoDB Atlas by any of three paths: a host-side custom tool, a self-hosted sandbox, or self-hosted MCP. Retrieval comes in four patterns, namely vector, full-text, RRF hybrid and `$graphLookup`. The cluster also holds the decisions and append-only audit trail of a human-in-the-loop fraud-review agent, which stops at the `requires_action` gate on risky cases. For CI there is an auto-resolving gate, and for production a webhook handoff.